The Tomorrow.io Weather MCP App is a plugin listed in the Claude marketplace, where its description also calls it Tomorrow.io Weather Widgets. It brings interactive widgets for weather, air quality, pollen and wildfire risk into Claude conversations. These widgets show live forecasts and conditions, and the listing says they cover any location. Tomorrow.io powers them, and the results appear right inside the chat with Claude.